Missing data or a changed developer identity at your telemetry collector can originate on the developer's own machine. Someone running Claude Code in the terminal is able to halt the sending of telemetry, and an export timeout made very short is one way of doing so. The identity attached to the data can be altered locally as well. Both are limits of the OpenTelemetry export that you set up in the Enterprise Admin Console.